When Claude answers a message that arrived through a two-way Claude Code channel (a research-preview MCP server feature that Team and Enterprise organizations must switch on), it supplies the conversation to reply in and the message to send. Those values are the required string arguments `chat_id` and `text` of a tool named `reply`, which the server's `ListToolsRequestSchema` handler lists. The call lands in the TypeScript `CallToolRequestSchema` handler, which passes the message to the server's outbound `send()` function, confirms, and rejects unfamiliar tool names:

```ts
mcp.setRequestHandler(CallToolRequestSchema, async req => {
  if (req.params.name === 'reply') {
    const { chat_id, text } = req.params.arguments as { chat_id: string; text: string }
    send(`Reply to ${chat_id}: ${text}`)
    return { content: [{ type: 'text', text: 'sent' }] }
  }
  throw new Error(`unknown tool: ${req.params.name}`)
})
```